**Q: Does Warp's feedback-to-skill loop only make sense for coding agents, or is it supposed to apply to any kind of agent?**

Michael Segner's article "How Warp builds self-improving agents on Claude" makes the broad claim: any agent, no matter what its task, gets better over time if one of these loops is built into it from the start. The loop captures human feedback signals and turns them into updates to skills, the files that encode an agent's knowledge outside the raw prompt. According to Segner, this expands agents from one-off helpers into capable systems that compound across an organization. The examples he gives come from Warp's own work, including code review, spec writing and issue triage.